Kenji develops a language-learning app for Apple devices, and a tester reports that her phone sometimes fails to obtain API access. He has a request identifier from the failure and wants to see Anthropic's record of the same attempt.

The Claude Compliance API keeps that record in its activity feed. The type `platform_app_attest_authentication` is logged when an attested mobile device attempts to exchange an Apple App Attest assertion for Anthropic API credentials. Kenji filters for it:

```
GET /v1/compliance/activities?activity_types[]=platform_app_attest_authentication
```

These activities can include `request_id`, the Anthropic API request identifier, which exists for correlation. Kenji searches the results for the identifier that he already holds and reads that attempt's details. Since `request_id` is optional and can be null, some attempts may not match this way.